`local-agent-mode-sessions/.../memory/memory/` is where Claude Desktop on third-party (3P) stores memory files, the short Markdown notes that Claude keeps about a user. The app doesn't sync them to a server. The files themselves leave the device if the user exports them or an administrator copies them. Their content travels another way too: what Claude reads from them becomes part of the session, so it goes to the configured inference provider with the rest of the conversation.